An IT administrator at an insurance broker is writing an onboarding page that tells employees which labels they can put on their Claude chats. He maintains the list by hand, and it keeps going stale.

Claude Platform exposes the answer through List Project Tag Keys. Members can add a tag to chats and sessions if its `allow_on_chats_and_sessions` field is `true` in that list. The field is `allowOnChatsAndSessions` in the Java and PHP SDKs and `AllowOnChatsAndSessions` in C# and Go.

The request takes an Enterprise Admin API key with the `read:project_tags` scope. His script calls List Project Tag Keys with such a key, keeps the tags whose field is `true`, and publishes those. To report on one afterward in the Usage and Cost Analytics API (tag reports are in beta, header `analytics-usage-cost-2026-08-24`), he groups with `tags.claude_apps[<key>]`.